**OpenTelemetry export from the Claude Agent SDK**

OpenTelemetry environment variables, set at the container or orchestrator level, turn on observability for a hosted Claude Agent SDK deployment. Once they are in place, `query()` calls export spans, metrics, and log events to your collector. That data shows which tools ran, how long they took, and where a session stalled. By default the exports leave out prompt text and tool inputs; including either one requires setting opt-in flags.